**Q: Could someone show me a minimal Python call where Claude uses tools from a remote MCP server? I learn best from code.**

Here is the pattern for the MCP connector (beta) in the Claude API's Python SDK, using Claude Opus 5.6:

```python
client.beta.messages.create(
    model="claude-opus-5-6", max_tokens=1024,
    betas=["mcp-client-2025-11-20"],
    mcp_servers=[{"type": "url", "url": "https://example/sse", "name": "example-mcp"}],
    tools=[{"type": "mcp_toolset", "mcp_server_name": "example-mcp"}],
    messages=[...],
)
```

The call goes through `client.beta.messages` and carries the `mcp-client-2025-11-20` flag in `betas`. The `mcp_servers` list gives the server's URL and a name, and the `mcp_toolset` entry in `tools` refers to the server by that same name, `example-mcp`. Replace the URL with your server's and fill in `messages` with your conversation. Anthropic opens the MCP connection server-side.